Nomura Research Institute's (NRI) document review system, implemented with Claude in Amazon Bedrock, keeps past review examples in a database and uses them as few-shot examples, meaning samples placed in the prompt. It also filters out common AI mistakes, such as suggesting non-substantive changes. Anthropic's case study on NRI states that the system matches human reviewer accuracy in identifying document issues.